**Why a component path in a Claude Code plugin manifest is invalid**

Four sample paths are each invalid in a Claude Code plugin's manifest for a different reason. `"/Users/name/plugin/commands"` is absolute, `"commands"` lacks the leading `./` that marks the plugin root, `"../shared/commands"` navigates to a parent directory, and `".\\commands"` uses a backslash, which is disallowed even on Windows. Paths such as `"./commands"` and `"./src/commands"` avoid all four problems. These constraints are the relative path rules that govern all component fields in `plugin.json`.